**Q: We're onboarding a second parent organization. The first one reads effective settings through the Compliance API without trouble. The new one has the Compliance API on too, so the same script should just work, right?**

Not necessarily. The effective organization settings endpoint is switched on for each parent organization individually, apart from the rest of the Compliance API. Access under your first parent says nothing about the second, and having the Compliance API turned on does not include it.

A parent organization without access receives 404 Not Found from the endpoint. A single 404 is ambiguous, since an unknown organization or a malformed UUID produces the same response. If every request under the new parent returns 404, contact your Anthropic representative.